**Q: I'd like every agent in my Claude Code workflows to use the same model, but my other subagents have models I chose on purpose. Will I have to override all of them together?**

No. Set the environment variable `CLAUDE_CODE_WORKFLOW_SUBAGENT_MODEL`, which arrived in Claude Code 2.1.296 on October 9, 2026. It was added to run every workflow agent on one model, and its reach ends there: subagents outside workflows keep the models they already have. That matches your split, with a single model across workflow agents and your individual choices left in place for the rest. Run `claude --version` to confirm that you have 2.1.296 or later before depending on it.